Mid-conversation tool changes (beta) let developers add or remove tools during a Messages API conversation without editing earlier turns. The feature is the adjustment for changing tools mid-session under preserved thinking, which returns an error by default when tools preceding an encrypted thinking block are modified. That check covers all accounts on Claude Fable 5.2 and Claude Mythos 5.2, and accounts created on or after August 31, 2026 (00:00 UTC) on Claude Fable 5.1, Claude Opus 5.5, Claude Sonnet 5.5, and Claude Haiku 5.5. Check availability on Amazon Bedrock, Google Cloud Vertex AI, and Microsoft Foundry.